An MCP server and an MCP client, the two sides of the Model Context Protocol, serve different goals for the developer who writes them. An MCP server is what a developer builds to expose their own service to other developers. An MCP client is what a developer builds to connect to MCP servers that already exist. Claude Academy's course "Building with the Claude API" notes that real-world projects typically implement just one of these components, not both.